Claude for Foundation Models, the beta Swift package that exposes Claude through Apple's Foundation Models framework, sends each request straight from the app to the Claude API. Apple is not part of that request path. Neither the prompts the app sends nor the responses Claude returns are seen by Apple.